Priya leads a team moving a payments library to a new language. She has written down how every construct should be translated, but nobody has tried those decisions on real files, and she doesn't want to launch many parallel agents on untested instructions.

Step 2 of the Claude Code Migration Kit (GitHub repository anthropics/code-migration-kit-with-claude-code) covers this moment. The rulebook, the document that settles each translation question once, has never met real code, so it is stress-tested before any fan-out of parallel translation work. Priya would run `prompts/03-stress-test.md`, which has two parts: a bakeoff that compares two independent translations, and a pilot run of the production pipeline on a handful of nasty files. The only output that survives the step is rule changes. Amendments to the rulebook are queued for Priya to decide on, and the agents never apply them on their own.